Take three eval cases in a hillclimb report (claude-api skill, state schema v2). On the first, the variant averages 8 over its repetitions and the reference averages 6, a delta of 2. On the second, the averages are 5 and 4, a delta of 1. The third case exists only for the reference, so it is skipped. The average delta is 1.5 over 2 shared cases. A `PairedDelta` stores those results as `mean: 1.5` and `n: 2`.